**`email` scope and `email_verified`: the checks for an unfamiliar `sub`**

The `email` scope and the `email_verified` claim come into play when Sign in with Claude (beta) returns an ID token whose `sub`, the per-app user identifier, isn't stored on any account. The scope is required for the first check: looking for an existing account with the same email address, which keeps one user from getting two accounts. The claim is the second check. It has only two states in the token: set to `true`, or not there at all.